Covenant enforceability, pay transparency, salary-history limits and exemption criteria are substantive rules that bear on an offer letter. In the Employment Legal plugin listed in the Claude marketplace, one skill looks over the offer letter along with any restrictive covenants, covers those rules, and includes a check of the jurisdiction. The name of that skill is `hiring-review`.